The Claude Admin API's Reveal Tunnel Token endpoint, `POST /v1/organizations/tunnels/{tunnel_id}/reveal_token`, has a single path parameter: `tunnel_id`, a string holding the ID of the Tunnel. It also takes two headers. `anthropic-version` is an optional string, and `anthropic-beta` is an array of `AnthropicBeta` values. The endpoint returns an MCP tunnel's connection token. It is deprecated, superseded by `/v1/tunnels` on the Claude API, and will be removed after a migration window.